**My agent builds `tools` fresh for each phase of a task. After the build phase I started getting 400 errors, even though the async build call ended long ago. What's wrong?**

Check whether the later phases dropped the build tool's definition. With async tools on the Claude API, where a custom tool call is answered with `"status": "running"` and finished by a late result, that tool's definition has to stay in every later request of the conversation. The requirement continues after the call has ended, and a request without the definition returns a 400 error.

If your aim is to stop Claude from calling the tool again, use mid-conversation tool changes and leave the definition in place. Keep the wait tool's entry too: a request whose `messages` contain a running result or a late result must have it.